An operations director oversees two factories that start their shifts at different hours and use different words for the same things. Her worry is that a stoppage logged at one plant could be interpreted using the other plant's settings.

Claude for Manufacturing, a plugin in the anthropics/claude-plugins-official repository, covers this in rule 7 of its handoff contracts, the files that define what one skill passes to another. Every contract carries the site it belongs to. Shift boundaries, vocabulary and capability are all site-scoped, so a payload that loses its site can be read against another plant's configuration. That is the exact failure the onboarding skill's `reference/config-profile.md` is structured to prevent. With the site travelling inside the payload, the skill that receives a record knows which plant's configuration applies to it.